**Filling in a missing workspace ID before a Claude request leaves PHP**

The goal is to give every request a workspace ID unless it already carries one, which suits an API key that isn't scoped to a single workspace. In the Claude API PHP SDK this takes three steps inside a closure: test with `hasHeader()`, assign the result of `withHeader()` back to `$request`, and return `$next($request)`. Such a closure is a middleware, and the client receives it in the list under `'middleware'`.

```php
use Anthropic\Client;
use Psr\Http\Message\RequestInterface;
use Psr\Http\Message\ResponseInterface;

$client = new Client(requestOptions: ['middleware' => [
    function (RequestInterface $request, callable $next): ResponseInterface {
        if (!$request->hasHeader('anthropic-workspace-id')) {
            $request = $request->withHeader('anthropic-workspace-id', 'wrkspc_...');
        }

        return $next($request);
    },
]]);
```